# Troubleshooting the Anthropic Python SDK: requests, fields and logs

**A documented parameter isn't taking the value I passed.** Look for the request options `extra_query`, `extra_body`, or `extra_headers` in the call. They exist to send extra or undocumented parameters to the Claude API, and they override documented parameters that share a name. The same behavior is the reason to fill them only with trusted input.

**I can't see what the SDK sends.** Set the `ANTHROPIC_LOG` environment variable. The SDK relies on the standard library `logging` module, and the value `info` gives one line per request. To view request bodies, use `export ANTHROPIC_LOG=debug`.

**My prompts show up in the logs.** That is the effect of the `debug` level, which logs request bodies. Such logs can include credentials, so keep them private.

**No spans reach my observability platform.** Check that your application registers an OpenTelemetry tracer provider. The SDK emits one span per sent request when a provider is registered.

**A response field is `None` and I don't know why.** For documented fields, `None` covers both a `null` value and a field that the API never returned. With `response` as the result of `client.messages.create(...)`, the test `"stop_sequence" not in response.model_fields_set` is true when `stop_sequence` was missing. If the field is `None` and the test is false, it was `null`.

**My call to an undocumented endpoint gets retried.** Requests made with `client.get`, `client.post`, and other HTTP verbs, such as `client.post("/foo", cast_to=httpx2.Response, body={"my_param": True})`, follow client options, and retries are among them.